**Three examples of non-promptable offerings**

Non-promptable offerings on Claude Platform reliably limit the instructions to Claude, the output from Claude, or both. A meeting recap limits the instructions: you write them, and people get a summary. A shopping assistant limits the output: people ask in their own words but receive only your listings. A fraud check limits both: people make a purchase and see "approved" or "declined."